Marta manages a small logistics team and opens her laptop each morning wanting to know what happened since yesterday. She asks Claude for a digest but types nothing about how far back to look. What period will she get?

The digest skill of the Enterprise Search plugin, published in Anthropic's GitHub repository anthropics/knowledge-work-plugins, settles this. A digest is a structured summary of recent activity across the user's connected tools, such as chat, email and cloud storage. When no time-window flag is given, the skill tells Claude to default to `--daily`, which covers the last 24 hours.

If Marta wants a longer stretch, she can add a flag. `--weekly` covers the last 7 days, and a custom range uses `--since`:

```
--since Monday
--since 2025-01-20
```

Leaving the flag off gives her the same window as typing `--daily`.